Two lines in the secrets file end in `API_KEY`, and a developer connecting a car-wash booking app to her local agent server doesn't know which one the app should send. She is also tempted to delete a line that holds only a user name.

In the `.env` file of the self-hosted Claude Managed Agents Compose stack, each of the five values has its own job:

| Variable | Purpose |
|---|---|
| `CMA_SERVER__API_KEY` | The server API key that applications send |
| `ANTHROPIC_API_KEY` | The Claude API key that the server uses for model calls |
| `CMA_PG_USER` | The name of the database's role |
| `CMA_PG_PASSWORD` | The database password |
| `CMA_STORE__CREDENTIALS_ENCRYPTION_KEY` | Encrypts the server's stored secrets |

Her booking app sends the value of `CMA_SERVER__API_KEY`, not the Claude API key. The user name line has to stay, because the stack doesn't start without `CMA_PG_USER`.